`sample_one_token` is the cache-warming helper in the Claude Cookbook speculative prompt caching example (May 15, 2025, Anthropic Python SDK). It deep-copies the default request arguments, which hold the `system` prompt and a `max_tokens` of 4096, lowers `max_tokens` to 1, and calls `client.messages.create`. The `messages` list passed to it holds only the context message, without a question. `MODEL` is `claude-sonnet-5-5`.

```python
DEFAULT_CLIENT_ARGS = {
    "system": "You are an expert systems programmer helping analyze database internals.",
    "max_tokens": 4096,
}

async def sample_one_token(client: AsyncAnthropic, messages: list):
    args = copy.deepcopy(DEFAULT_CLIENT_ARGS)
    args["max_tokens"] = 1
    await client.messages.create(
        messages=messages,
        model=MODEL,
        **args,
    )
```